**Getting a 404 on `anthropic_beta_external_storage`. Why?**

The API answers with a 404 when Anthropic has not enabled External Storage for your organization. External Storage is the feature in which Anthropic writes inference data to a bucket in your own cloud account, and `anthropic_beta_external_storage` is the resource that manages it in the Anthropic Terraform provider. Until Anthropic turns the feature on for your organization, that 404 is the expected response. Check your credentials as well: this resource needs an organization-level credential, so the provider must be running with one.